A product manager at a home appliance company is scoping a support screen for an iPhone app. She wants customers to be able to type to support, talk on camera or book a call back, and she asks her developer what Zoom Contact Center defines for these.

Her developer checks the iOS reference map in the partner-built Zoom plugin, a Claude plugin in Anthropic's knowledge-work-plugins repository. It lists four service protocols for the Zoom Contact Center iOS SDK, a protocol being a named set of methods:

- `ZoomCCService`
- `ZoomCCChatService`
- `ZoomCCVideoService`
- `ZoomCCScheduledCallbackService`

Three of the names match her wish list: chat, video and scheduled callback. The fourth, `ZoomCCService`, has no channel in its name. The map gives only the names, so the developer looks up each protocol's methods in the SDK headers, which the map treats as a primary reference.